Manually shrinking or recompressing an image before attaching it is the remedy when Claude Code's automatic downscaling fails on an oversized file. Two situations call for it: the pixel dimensions are above a limit such as 2000x2000px and image processing failed, or the file is above the API's size limit and compression failed. Claude Code reports either one with an `Unable to resize image` error. Aim below whichever limit that message names, because the pixel value varies and may read `2576x2576px` instead.